Noor copied a model name from a friend's setup into Claude Code, both for her terminal sessions and for a nightly script that summarizes her lab's code changes. In the terminal she gets:

```text
There's an issue with the selected model (claude-...). It may not exist or you may not have access to it. Run /model to pick a different model.
```

The configured model name was not recognized, or her account lacks access to it. The remedy depends on how Claude Code is running.

In the interactive CLI, she runs `/model` and picks from the models available to her account.

Her script uses non-interactive mode (`-p`), where the hint reads `Run --model`. There she passes `--model` with a valid alias or ID, or sets the `ANTHROPIC_MODEL` environment variable. On the Anthropic API, an alias such as `sonnet` works:

```bash
claude -p "Summarize today's changes" --model sonnet
```